**Q: How can I restrict a Slack search to one channel, leave a channel out, or look only at my DMs with someone?**

Location filters do this, and the slack-search skill in the partner-built Slack plugin (anthropics/knowledge-work-plugins) lists four of them:

```
in:channel-name
in:<#C123456>
-in:channel-name
in:<@U123456>
```

The first searches within a specific channel given by name, and the second does the same with the channel's ID. A leading minus sign, as in the third, excludes a channel. The fourth searches direct messages (DMs) with a user. The IDs `C123456` and `U123456` are placeholder examples, to be replaced with a real channel or user ID.